**Update RBAC Group (Claude API, beta)**

Update RBAC Group is a beta organization endpoint of the Claude API that updates the name of an RBAC (role-based access control) Group. It is a `POST` request to the path of the group, identified by `rbac_group_id`. One restriction applies: groups provisioned by an identity provider, which have source type `"scim"`, cannot be modified via the API.

```http
POST /v1/organizations/rbac_groups/{rbac_group_id}
```